Geologists at a mining company let Cowork run a scheduled task in the cloud that summarizes drill reports. Building a results feed, the developer searches for sessions with an agent ID, reasoning that automation means a bot, and finds none of the runs.

Ownership follows the task. In the Compliance API's remote session list, each cloud run of a Cowork scheduled task happens in a `cowork_remote` session with the same owner as the task. If a user created the task in Cowork, `user` identifies that person, while `agent_id` and `started_by_user` are `null`. Filtering on the creator matches those sessions:

```bash
curl --fail-with-body -sS -G \
  "https://api.anthropic.com/v1/compliance/apps/sessions/remote" \
  -H "x-api-key: $ANTHROPIC_COMPLIANCE_ACCESS_KEY" \
  -H "anthropic-version: 2026-10-21" \
  --data-urlencode "user_ids[]=user_01WxYzAbCdEfGhJkMnPqRsTu"
```

This needs Claude Enterprise and the `read:compliance_user_data` scope.